To retire the `managed-settings.json` file that you push to each developer's computer for Claude Code, you need another route for its settings. In a Claude Desktop third-party (3P) organization, that route is sign-in: settings stored centrally arrive when a developer signs in to your organization from Claude Code in the terminal or in VS Code. Move the settings first, and delete the file from the computers afterward. Most of the file's settings can make the move, though not all of them. The place you move them to is the Enterprise Admin Console.